**Briefing: the iHatePosting plugin in the Claude marketplace**

iHatePosting is a plugin listed in the Claude marketplace, and its maker is Parag Hasmukhbhai Gajera. Its listing describes it as a "social media automation skill for the iHatePosting CLI". CLI stands for command-line interface, a program operated by typed commands. The name iHatePosting therefore refers to two connected things: the command-line tool, and the marketplace plugin that supplies a skill for working with that tool.

**What it is for**

According to the listing, the skill covers four kinds of social media work done through the iHatePosting CLI:

- It schedules posts.
- It manages integrations.
- It uploads media.
- It tracks analytics.

**Where it works**

The listing gives the plugin's reach as 15 platforms and names each of them:

1. X
2. LinkedIn (profiles and pages)
3. Instagram
4. Facebook
5. Threads
6. YouTube
7. TikTok
8. Pinterest
9. Bluesky
10. Mastodon
11. Google Business
12. Discord
13. Slack
14. Telegram
15. Tumblr

LinkedIn is the only entry that carries a qualifier. Both LinkedIn profiles and LinkedIn pages are included, and together they count as one platform in the total of 15.